Fatima sits on a team at an investment firm that must sign off on what each portfolio holding is said to be worth. For every estimate she asks whether it lines up with similar companies, whether the method is sound, and whether it meets the firm's own bar.

Anthropic's Valuation reviewer performs those checks. It checks valuations against comparables, methodology, and the firm's review standards. It is one of the finance and operations roles among Anthropic's ten pre-built finance agent reference architectures.

Because it is delivered as a template packaging the skills, tools, and data connections that the workflow needs, Fatima's firm can customize it to its modeling standards, data sources, and review steps. It can run as a plugin in Claude Cowork and the Microsoft 365 add-ins, or via Claude Managed Agents in the Claude Platform. Fatima reviews and approves its outputs in either setup.